**We chain several outcomes in one Claude Managed Agents session, one after another. What key groups the grader events by outcome?**

Group on `outcome_id`, a server-assigned value such as `outc_01a...`. In Managed Agents (beta), all three evaluation events carry it: `span.outcome_evaluation_start`, `span.outcome_evaluation_ongoing` and `span.outcome_evaluation_end`. The echoed `user.define_outcome` event gives you the same identifier when the outcome is created.

The end event has a second identifier, `outcome_evaluation_start_id`, which normally holds an event ID such as `sevt_01def...`:

```json
{
  "type": "span.outcome_evaluation_end",
  "outcome_evaluation_start_id": "sevt_01def...",
  "outcome_id": "outc_01a..."
}
```

That excerpt shows the usual case. If a `user.interrupt` arrived before evaluation started, `outcome_evaluation_start_id` is an empty string, so check it before any lookup.